# Decision guide: which key scopes to use for Security posture results

The Compliance API endpoint `GET /v1/compliance/organizations/{organization_id}/security_posture` returns an organization's security controls and some of the attestations recorded on them. The scopes on your Compliance Access Key decide whether the call succeeds and whether `attested_by`, the object identifying who attested, is filled.

| Scopes on the key | Outcome |
| --- | --- |
| `read:compliance_org_data` only | Results are returned; `attested_by` is `null`. |
| `read:compliance_org_data` and `read:compliance_user_data` | `attested_by` can be filled. |
| `read:org_audit` | `attested_by` can be filled. |
| `read:compliance_user_data` only | 403 |

**You need only control results.** Use `read:compliance_org_data`.

**You need to know who attested.** Pair the two compliance scopes or use `read:org_audit`. Expect an ID rather than a profile: `attested_by` identifies the person by `user_id`, the same value as the `actor`'s `user_id` on the attestation activity. List organization users supplies names and email addresses for current members.

**You need attestation comments.** No scope choice delivers them. The endpoint sends `null` for every `comment` and reports `comments_status` as `not_enabled` or `not_permitted`, even when the Security posture page displays a comment. Neither a `null` nor `not_enabled` shows that no comment was written.

If a new key fails, the status code narrows the cause. Errors share the body format of the rest of the Compliance API.

* 401 `authentication_error`: the key is absent, unrecognized, or neither a Compliance Access Key nor an Admin API key. Send a valid Compliance Access Key in `x-api-key`.
* 403 `permission_error`: the key may not call the endpoint, usually because it has neither `read:compliance_org_data` nor `read:org_audit`.
* 400 `invalid_request_error`: look at the request and setup instead. The `anthropic-version` header is missing or invalid, a query parameter was sent, or the parent organization does not have the Compliance API enabled.